A consultant at Nadia's firm asks whether he may send something he built with Claude to a client outside the company. Another wants to know why a colleague elsewhere has starting templates that she cannot see. Nadia, the administrator, has been answering such questions case by case in chat.

Both questions concern artifacts, which are pieces of content that Claude makes and that users can edit and share. On Claude Team and Enterprise plans, admin settings for artifacts control two things: which templates members can use, and who can share outside the organization. Nadia decides which templates the firm allows and who is permitted to share externally, and she then sets those choices in the admin settings. Anthropic's Artifacts admin guide for Team and Enterprise plans shows where to change each setting.